**Where a gateway finds the developer's credential**

To authenticate a Claude Code request, an LLM gateway needs to know where the credential arrives and what kind it is. A developer using company sign-in sends that sign-in's token. A developer who has only a claude.ai login, with no company sign-in and no gateway credential, sends the login's token. Both of those tokens come in `Authorization`. A gateway credential can land in `Authorization`, in `x-api-key`, or in both headers, according to the credential variable chosen by the developer.